According to its marketplace listing, the Go LSP (gopls) plugin lets Claude use gopls, the official Go language server, to understand a Go codebase. With the plugin installed in Claude Code, the listing says, Claude navigates between definitions and references, identifies issues and suggests refactorings. Users request this help in plain language, with prompts such as "find all references to this function" or "refactor this struct".